Who sells the most in a given Etsy category? Sellers who ask that, or who want to see a niche's best sellers or top shops, are covered by one of the six skills in the Competitor Shop Tracker for Etsy plugin for Claude. Using listings, reviews or sales as the measure, it displays a category's leading shops, and it is named top-shops-in-category.